**Q: I picked Custom header, typed the name our gateway uses, and Claude threw an error when I saved the connector. Can't I send any header I like to my own server?**

No. Anthropic reviews and approves each custom request header name before Claude sends it to a third-party server. The review exists so that connector configuration can't be used to send arbitrary header names. When the name you enter in the **Add custom connector** dialog isn't approved, Claude rejects the save with an error, which matches what you saw. To request approval for the name, contact Claude support. If your gateway can accept a standard name from the dialog's list, such as `x-api-key` or `x-auth-token`, every connector can use those already.